**Raw token counts for a status line**

If you want token numbers in the Claude Code status line (the bar that displays your script's output), the stdin JSON reports what is in the context window as of the latest API response. Input tokens, with cache reads and writes counted in, are `context_window.total_input_tokens`, and output tokens are `context_window.total_output_tokens`. The last API call's counts, split by type, are in the object `context_window.current_usage`.

```json
{
  "context_window": {
    "current_usage": {
      "input_tokens": 8500,
      "output_tokens": 1200,
      "cache_creation_input_tokens": 5000,
      "cache_read_input_tokens": 2000
    }
  }
}
```